For an NVIDIA OpenShell policy to govern all of an agent's network access, the sandbox has to be the agent's sole way out. Claude Managed Agents tools that execute on Anthropic's side never enter the sandbox, so the policy cannot see them, and any MCP server someone adds opens a further path of the same kind. To close the built-in paths, the agent file in the claude-quickstarts OpenShell demo disables two tools, `web_fetch` and `web_search`.